A hotel chain's booking assistant sends the same short block of instructions, about 300 tokens, with every guest message. The developer wants to stop paying full input price for repeated text and wonders whether a prompt this small qualifies for reuse.

The relevant feature is prompt caching, which bills cache reads at a lower rate than regular input. On Claude Haiku 5.5 (`claude-haiku-5-5`), the minimum cacheable prompt length is 512 tokens, so a 300-token prompt falls short. If the instructions later grow to include room policies and reach 512 tokens or more, they meet the minimum.

For prompts up to 100,000 tokens, Claude Haiku 5.5 charges $0.01 per million tokens for cache reads, against $0.10 for input. She should count tokens for this model specifically, since the same text is approximately 30 percent more tokens than on Claude Haiku 4.5.